When you want Claude Code to look at files with no ability to edit them or run bash, define an agent whose only tool is Read. Put its settings between `---` markers at the top of a Markdown file, then write the prompt text below the closing marker. Saved as `.claude/agents/ReadOnly.md`, this gives you the `ReadOnly` agent, which you can start with `claude --agent=ReadOnly`.

```
---
name: ReadOnly
description: Read-only agent restricted to the Read tool only
color: blue
tools: Read
---

You are a read-only agent that cannot edit files or run bash.
```